`SELF_HOSTED_AGENT_PROXY_LOG_FILE` names a file to which Claude Code's self-hosted Agent Proxy appends its log lines, in place of standard error. The value is an absolute path, and the variable has no default. The proxy neither rotates the file nor caps its size. Rotate it yourself with a tool such as logrotate, using `copytruncate`.

```bash
export SELF_HOSTED_AGENT_PROXY_LOG_FILE=/path/to/agent-proxy.log
```